**Decision Guide: Which Grasp Skill Fits the Question?**

Grasp is a deal-work plugin for Claude whose skills each state when they should be used. The questions below sort requests among four of those skills.

**Is the task about a single company?** When the current task is to resolve, validate or analyze one specific company in Grasp, the fitting skill is company-lookup. Typical cases are understanding a named target, a buyer, a reference company or a sample company.

**Has the user asked for a map of a market?** An explicit request for a competitive map points to competitive-mapping. The skill also applies if the user chooses a competitive map as the answer to a broad market request. Such a map shows how an industry in a given geography divides into archetypes.

**Does the user want people to contact?** The finding-contacts skill has two conditions: the user must explicitly ask for person-level outreach contacts, and the request must concern a selected set of Grasp companies or buyers. Work emails, phone numbers, LinkedIn profiles of individuals, and contacts for a CEO, CFO, founder or owner all fall within it.

**Is the question about change over time?** Grasp company monitors and monitored values belong to the monitoring skill. It answers what is being watched and what changed since a date or during a period. It also summarizes monitor updates, and it is the skill for starting or stopping a recurring monitor.

For two of these four skills, competitive-mapping and finding-contacts, the trigger is worded around what the user explicitly asks for.